**Q: I've tested plenty of prompts by comparing outputs to expected answers. Why doesn't that cover an agent?**

The difference is that an agent changes things. Anthropic's article "Don't let infrastructure slow down your agent build" distinguishes three cases:

- **A single LLM call** can be tested by comparing its output with an expected one.
- **A workflow** follows a path set in code, so each step can be tested the same way.
- **An agent** acts on systems over many steps, so a test needs tools to call, data behind those tools, and a way to check what changed.

The article's hypothetical accounts payable agent is an example: it reads an invoice, purchase order and goods receipt, looks up contract terms, decides on a cause and proposes a resolution.